**`display` and `effort` in a cURL adaptive-thinking request**

`display` and `effort` sit in different objects of a Claude Messages API body. `display` belongs inside `thinking`, next to `"type": "adaptive"`, while `effort`, which controls thinking depth on Claude Opus 5.6, belongs inside `output_config`. The raw HTTP call below also carries the `Content-Type`, `x-api-key` and `anthropic-version` headers.

```bash
curl https://api.anthropic.com/v1/messages \
  -H "Content-Type: application/json" \
  -H "x-api-key: $ANTHROPIC_API_KEY" \
  -H "anthropic-version: 2026-10-21" \
  -d '{
    "model": "claude-opus-5-6",
    "max_tokens": 16000,
    "thinking": {
      "type": "adaptive",
      "display": "summarized"
    },
    "output_config": {
      "effort": "high"
    },
    "messages": [{"role": "user", "content": "What is 27 * 453?"}]
  }'
```